**What happens if our EFS bucket becomes unreachable?**

*Someone changed permissions and I think Anthropic lost access to the bucket. How long do we have?*

Act now: restore access and tell your account team right away. Enterprise Frontier Safeguards (EFS), in beta on Claude Models on Google Cloud (Google managed), writes retained prompts and responses to that Cloud Storage bucket, and two clocks apply.

* **Refusals:** After a grace period of up to 24 hours, requests from the affected end customers to the models that EFS covers are refused.
* **Data loss:** Records that can't be written within 72 hours are lost.

The grace period is a maximum, so don't count on the full 24 hours. Every end customer who uses that bucket is affected.